No schedule governs thinking titles, the beta status lines in a streamed Claude Messages API response. One thinking block might produce several, another none at all, and the flow can end while reasoning is still going. Three habits cover this. Keep the app's own indicator visible until a title shows up. Don't interpret a quiet period as a stall. Add an estimated token count to the same stream so that progress stays visible after the titles stop.